According to the Smart Embed Event Contract, a reference file in the phone skill of the partner-built Zoom plugin for Claude, Zoom Smart Embed emits these call-related event types:

```
zp-call-ringing-event
zp-call-connected-event
zp-call-ended-event
zp-call-log-completed-event
zp-call-recording-completed-event
zp-call-voicemail-received-event
zp-ai-call-summary-event
```

Six of the seven names start with `zp-call-`. The exception is `zp-ai-call-summary-event`, which starts with `zp-ai-`. The contract places all of them under its core emitted event types.